To get a list of agents into a Terraform configuration, Anthropic's public beta Terraform provider (repository anthropics/terraform-provider-anthropic) offers a data source whose results arrive in an attribute called `items`. That attribute is read-only: the provider fills it in, and a configuration does not set it. The data source that does this is named `anthropic_beta_bedrock_agents`.

```hcl
data "anthropic_beta_bedrock_agents" "listing" {}
```

After this block is read, the agents are available at `data.anthropic_beta_bedrock_agents.listing.items`.